**The `/usage-credits` command in Claude Code**

`/usage-credits` lets a developer manage or request usage credits from within Claude Code. It is one of the things to try after "You've hit your session limit" or "You've hit your weekly limit", the messages for a seat-based usage window on a subscription plan. Switching models with `/model` doesn't restore access in that situation, because the window is shared across all models.

```text
/usage-credits
```